**Glossary for the Small Business plugin's connector map**

These terms come from the connector map that the smb-router skill uses in Anthropic's Small Business plugin, found in the repository anthropics/knowledge-work-plugins.

**Required.** A connector needed for a skill's connected path only. The map states that all skills work with zero connectors. Some skills list no requirement at all, among them `business-pulse`, `job-post-builder` and `contract-review`. The requirement for `report-builder` is any one data source.

**Zero-connector fallback.** The way a skill runs with nothing connected, which is always available. For `report-builder` it is a CSV/XLSX upload, described as fully functional. `business-pulse` draws on whatever exists or on pasted data, `job-post-builder` stands fully alone, and `contract-review` treats file upload as its primary mode.

**Gate.** The connector condition that a connected path has to meet.

**Manifest registration.** The plugin's own entry for a product, written `small-business:<name>`. An owner may also have their own connector for the same product. Both entries count as one connector, and a gate opens when either of them is authorized.

**Call shape.** A parameter shape that a connector requires but that its tool description does not make obvious. The shared file `connector-call-shapes.md` gathers these shapes, and a skill reads the row for a connector ahead of its first call to that connector.